**`browser_state` as the result of tab management calls**

`browser_state` is the content block in which your application reports its open tabs to the Claude API. For the browser use tool's tab management members (`new_tab`, `list_tabs`, `switch_tab`, `close_tab` in `browser_toolset_20260801`), a successful result consists of exactly one such block, with no text and no image beside it. For example:

```json
{
  "type": "browser_state",
  "tabs": [
    {
      "tab_id": "tab-1",
      "title": "Documentation",
      "url": "https://example.com/docs",
      "active": true
    }
  ]
}
```